**Q: Just tell me the best chunking strategy for RAG so I can stop comparing.**

No single strategy is best. Chunking is the step in a RAG (Retrieval Augmented Generation) pipeline that breaks documents into pieces, and the right approach for a Claude API project depends on three things: your specific documents, your use case, and the trade-off you accept between implementation complexity and chunk quality. Size-based chunking is easy to implement and handles any document, though the results may be imperfect. Semantic-based chunking yields the most relevant chunks but is computationally expensive and more complex to build. Structure-based chunking works only when document structure is guaranteed, and sentence-based chunking is a middle ground for most text documents.